Effective dates, thresholds, standards, regulator guidance, post-2023 amendments and specific delegated or implementing acts share a status when Claude cites them from model knowledge during an AI use case triage: the references are real, yet they should be checked. The label for that group is `[verify]`. It sits in a three-tier citation scheme, together with `[settled]` and `[verify-pinpoint]`, laid out in the use-case-triage skill that Anthropic publishes in the ai-governance-legal plugin of its claude-for-legal repository.